# An Evaluator's Guide: DXC's Five Criteria and What Assure Does About Them

Before selecting a model for Assure, its insurance orchestration platform, DXC Technology set five criteria. Anthropic's customer case study reports that Claude cleared them in DXC's evaluations and benchmarks. The guide turns each criterion into a question and notes related features or results the case study describes.

**Is every action traceable?** DXC wanted governance by default. Assure records each action by a person or an agent, including who decided, on what basis and at what moment, so a regulator can rebuild any decision from start to finish. Claude-powered agents work within set authority levels. Calls with material, legal or financial weight pass through checkpoints that humans own.

**Is the work headed for production?** DXC ranked production over pilots.

**Does it address the core?** DXC's reasoning was that claims account for 75% of an insurer's cost and underwriting for 25%. On the claims side, the case study reports that intake backlogs for carriers on DXC's platforms dropped from days to minutes or less.

**Can returns be measured?** DXC asked for returns that are measurable decision by decision.

**How soon does value arrive?** Speed to value was the last criterion. Assure includes smart apps, which are purpose-built agents that each handle a single job. One example handles first notice of loss when an accident is reported, and another handles reserving, the setting aside of money for a claim. The case study says these let clients start small, prove value and then scale.